# Traces and attribute length in Claude Desktop on 3P telemetry

Claude Desktop on 3P, the app as run in third-party deployments, can send OpenTelemetry (OTLP) data to a collector that your organization chooses. Two managed-configuration keys shape that export: one adds traces, and the other caps how much captured text an attribute can hold.

**Traces.** The boolean `otlpTracesEnabled`, shown in the app as "Export traces" and available since version 1.22209.0, adds OpenTelemetry traces to what the collector receives. It depends on `otlpEndpoint`: without an endpoint, turning it on does nothing. Once `otlpEndpoint` is set, this single key is the only thing that determines whether tasks and Code sessions export traces. Claude Code settings belonging to a user or a project cannot override it, and neither can managed settings. If the key is unset or `false`, traces stay off even when one of those places turns tracing on.

**Length.** The integer `otlpAttrMaxChars`, shown as "Telemetry attribute length limit" and available since version 2.31226.0, is the maximum number of characters of captured content, such as a raw API body. It accepts values from 256 to 15,000,000. Tasks and Code sessions use 61,440 when it is unset, and there the limit covers model responses, tool content and raw API bodies. User prompts in tasks and Code sessions are not subject to it.

The Claude add-in for Microsoft 365 reads the same key with its own numbers. Its limit is 4,000 characters when the key is unset, and any value greater than 32,000 is treated as 32,000.